On-demand compaction (Claude API beta `compact-2026-09-04`) takes exactly the `messages` of a previously sent request, for two reasons. First, the kept turns, those that stay after the summary, must come directly after the summarized messages. Second, the first kept message must not be one that the API would merge into the last summarized message. Merging applies to a message of the same role as that last one and to a `role: "system"` message.